**Q: I want to revise a shared doc that already exists and has some diagrams in it. How does the doc-coauthoring skill deal with that?**

For an existing shared document, Anthropic's doc-coauthoring skill (anthropics/skills on GitHub) tells Claude to read its current state through the appropriate integration and then check for images without alt-text, the written description attached to an image. If some images lack it, Claude is to explain the skill's reasoning: when others use Claude to understand the doc, Claude won't be able to see those images. Claude then asks whether you want alt-text generated. If you do, it requests that you paste each image into the chat so that it can write descriptive alt-text.